**Q: Something about how Claude API charges work isn't clear to me even after reading up on it. Is there a person or inbox at Anthropic I can ask?**

Send it to support@anthropic.com. That address is where Anthropic takes additional questions about Claude API pricing. A few related needs have their own destinations. Enterprise pricing options, such as custom terms or volume discounts, go to the sales team at sales@anthropic.com. A trial for an enterprise evaluation is requested through claude.com/contact-sales. Buying credits or managing payment methods is done on the Billing page of the Claude Console, `platform.claude.com/spending/billing`. For a general pricing question that fits none of those, email support@anthropic.com.